**Q: New to Claude Code here. Where do I tell it "go ahead with this tool, check with me on that one, never touch this other thing"?**

That all lives in one settings object named `permissions`. It decides three things about tools: which ones Claude can use without asking, which ones trigger a prompt, and which ones are blocked. The same object also sets the default permission mode that new sessions start in.

You can place `permissions` in any Claude Code settings file: your user file at `~/.claude/settings.json`, the project's `.claude/settings.json`, the local `.claude/settings.local.json`, or the managed settings your organization deploys. It is unset by default. Every setting whose name starts with `permissions.`, such as `permissions.allow`, nests under this object.